A developer at an energy trading company is writing the check that his gateway runs on each request from the Claude Office add-in, and he needs to know what values to compare. With `entra_scope` or `gateway_auth_source=entra` in the manifest, the add-in sends an Entra access token as `Authorization: Bearer`. The claude-for-msft-365-install plugin lists what the company's backend should expect:

- `iss` (issuer): `https://login.microsoftonline.com/<tenant-id>/v2.0`
- `aud` (audience): the Application ID URI of the company's own Entra app, `api://<app-guid>`
- `scp` (scopes): the scope or scopes that the app exposed, space-separated
- JWKS (the signing keys): `https://login.microsoftonline.com/<tenant-id>/discovery/v2.0/keys`

The `/v2.0` issuer depends on `"accessTokenAcceptedVersion": 2` being set in the app Manifest. US Gov tenants use the `login.microsoftonline.us` host for `iss` and JWKS, and keyless direct Foundry access involves no company backend.